**Q: Just installed the Zoom plugin in Claude and the Zoom MCP connector returns `401 Unauthorized`. What did I miss?**

In the error reference of the Zoom plugin's `zoom-mcp` skill, `401 Unauthorized` means the bearer token is missing or was rejected at the endpoint. The fix has two parts. Set the environment variable that the bundled connector expects:

```bash
export ZOOM_MCP_ACCESS_TOKEN="your_zoom_user_oauth_access_token"
```

Then restart Claude or re-enable the plugin, so that the bundled MCP server definition is restarted. The value should be a Zoom user OAuth access token: the skill documents a General app with user-level OAuth as the execution path and says not to rely on Server-to-Server OAuth here.